Settling who an app is for before discussing what to build is the sequence a user asks Claude to follow at the start of one Anthropic workshop sample. Step one is a joint brainstorm on the audience for a bill-splitting app. Step two, introduced by the words "and then interview me in-depth", has Claude question the user about what should be built. This two-step request is the phase 1 exploration prompt of "How We Claude Code", found in the `phase-1-exploration` folder of that workshop in the GitHub repository anthropics/cwc-workshops.